Under Access Transparency, the Claude Platform feature that logs Anthropic employees' views of customer content, human access is tied to a published reason code. Two purposes permit it: safety review and incident response. The recording comes from Anthropic's internal tools themselves. Any internal tooling that can reach an organization's covered content (eligible prompts and responses from the Claude Messages API or Claude Code sessions) is instrumented so that each view emits an event.